An agent that builds Excel spreadsheets and also follows a team's release checklist can draw the two abilities from different places. In the Claude Managed Agents beta, the pre-built `xlsx` skill is attached when the agent is created, while a `release-process` skill is discovered under `.claude/skills` in a GitHub repository that the cloud-sandbox session mounts. You don't have to choose one route, because skills found through a `github_repository` resource work alongside those in the agent's `skills` array.